**Q: Our legacy app has a README and plenty of comments, but I don't trust them. Will the code-modernization plugin tell me where the docs fall short?**

Yes. The plugin's modernize-assess command has a documentation-gaps step when it assesses a single system. Claude is instructed to compare what the code does with what the README, the docs and the comments say about it. From that comparison it lists the top 5 behaviors or subsystems that a new engineer would need explained. The list is limited to those five and appears under the Documentation Gaps heading of `analysis/$system/ASSESSMENT.md`, where `$system` is the name of the system you asked the command to assess.